Which release of the `ant` CLI a CI runner needs depends on what the repository declares. If an agent file names another agent by file path under `multiagent.workflows.predefined_agents` or `multiagent.subagents.predefined_agents`, install 1.40.0 or later. If the project has no such paths but declares a vault as a file, 1.34.0 or later is enough. Below both thresholds sits the baseline of 1.30.0, the oldest version that supports the command that syncs these files with the Claude API: `ant apply`.